`BetaManagedAgentsCustomToolParams` defines a custom tool for a Managed Agents (beta) agent in the Anthropic C# SDK. A tool defined this way runs without approval by default. It has a `PermissionPolicy` of its own, and setting that property on the custom tool is what changes the behavior. Leave the property unset and no approval step precedes the tool's calls.